**Which scores led to which MCP SDK tier**

A perfect conformance result of 100%, GitHub support stats of 5 days and good self-reported documentation added up to Tier 1, the fully supported level for Model Context Protocol (MCP) SDKs. Documentation that was equally good, paired with 85% conformance and 10 days, produced Tier 2. The experimental Tier 3 went to the combination of 60% conformance, 100 days and minimal documentation. These three cases, labeled SDK C, SDK A and SDK B respectively, formed the example requirements matrix of SEP-1730, the SDKs Tiering System proposal dated 2025-10-29.